**Q: I'm adding a new hire to our Claude Console organization, and he'll work in two workspaces. How many roles will he end up with?**

Three in total. Roles in a Claude Console organization come at two levels. At the organization level, each member has exactly one organization role, such as admin or developer. At the workspace level, the member has a role in each workspace that they can use.

For your new hire, that means one organization role, say developer, plus one workspace role for the first workspace and one for the second. If he can later use a third workspace, he has a role in that one too, while his count of organization roles stays at one.